**Q: Homebrew or curl for the `ant` CLI? I do my Claude Managed Agents work on a Mac but sometimes SSH into Linux.**

On macOS, either one installs Anthropic's `ant` CLI. The Homebrew route is:

```bash
brew install anthropics/tap/ant
```

The install-script route is:

```bash
curl -fsSL https://platform.claude.com/install/ant.sh | sh
```

The difference is platform coverage. Homebrew is the option given for macOS, while the curl command covers macOS, Linux and Windows Subsystem for Linux (WSL). Since you move between a Mac and Linux machines while working with the Claude Managed Agents beta, the curl command lets you use one line in both places. Using Homebrew on the Mac and curl on Linux works too.